A developer at a furniture retailer needs product descriptions for a whole catalogue and has written a PHP loop that sends one request per item. She would rather hand over the whole list in a single call and collect the answers later. The Message Batches API in the Claude API fits this job, because one batch holds many message requests. In the PHP SDK she calls `create()` on `$client->messages->batches` and passes an array of request entries through the named argument `requests:`.

```php
$batch = $client->messages->batches->create(requests: [
    ['customID' => 'req-1', 'params' => ['model' => 'claude-opus-5-6', 'maxTokens' => 1024, 'messages' => [...]]],
    ['customID' => 'req-2', 'params' => [...]],
]);
```

Every catalogue item becomes one entry in that array. The returned object has an `id`, read as `$batch->id`, which she uses afterwards to check progress and fetch results.